**Setting up a customer agreement that bills over time**

Hana handles revenue accounting at a software firm that uses DualEntry. A customer has just signed an agreement, and she needs to set out when the customer is billed and when the income is counted as earned.

The DualEntry plugin for Claude covers this work. According to its Claude marketplace listing, it can draft revenue recognition contracts with automated billing and recognition schedules. Three of its tools concern contracts:

- `create_contract`
- `get_contract_detail`
- `preview_contract_schedule`

The names indicate the jobs Hana has in front of her: previewing a contract's schedule, creating the contract, and retrieving its details. She can do this from a Claude conversation, within her existing DualEntry role and permissions, which govern the plugin's access.